`managedMcpServers` and `microsoftAuthBroker` are Claude Desktop configuration keys that v1.25927.0 (2026-08-04) made supported on standard deployments in addition to third-party (3P) ones. As a result, an administrator can enable the built-in Microsoft 365 connector by adding it to `managedMcpServers` through MDM (device management). The connector stays off unless it is configured.